**Restarting the exchange once a security scan completes**

Claude started a scan through a slow custom tool, ended its turn, and the findings are now ready. The application moves things forward by sending them in a `user` message, with no other content required, provided that Claude's last response wasn't empty. What comes back may be new tool calls or another ended turn. If Claude had proposed something risky, such as a deploy, delivering the findings isn't the user's consent to it. With async tools on the Claude API, output delivered this way is called a late result.